Anthropic's Grab case study describes a virtuous cycle that begins with the Claude-powered Merchant AI Assistant. Merchants implement its recommendations, such as adding menu photos, launching targeted promotions, or optimizing their listings. Consumers can then find a platform with engaging offers and diverse options. Better-performing merchants lead to satisfied customers, and the case study says this strengthens the Grab platform.